The `agent` key in Claude Code settings starts sessions as a named subagent. A session launched this way takes on that subagent's prompt, its tools and its model. You can place `agent` in any settings file, meaning `~/.claude/settings.json`, `.claude/settings.json`, `.claude/settings.local.json`, or the managed settings that your organization deploys.